**My headless Claude Code run died with "MCP tool mcp__permissions__approve (passed via --permission-prompt-tool) not found. Available MCP tools: none". What is it telling me?**

Claude Code looked for the tool you passed to `--permission-prompt-tool` when the run first needed a permission decision, and that tool wasn't among the connected MCP tools. The full message, which shows your own tool's name, looks like this:

```text
Error: MCP tool mcp__permissions__approve (passed via --permission-prompt-tool) not found. Available MCP tools: none
```

Two causes produce it. Either the MCP server that provides the tool never connected, or no connected server exposes a tool by that name. The list after `Available MCP tools:` names the MCP tools that were connected, so compare your tool name against it. In this example the list reads `none`.